Work that touches configuration files, environment variables or CI/CD pipelines belongs in Claude Code, Anthropic advises, as do generating boilerplate client code, building test suites and implementing complex authentication across multiple files. Work done before implementation goes to Claude.ai: sizing up a new API, learning its authentication requirements, planning error handling strategies and using web search to research how a vendor's API behaves. Anthropic drew this division on October 27, 2025 in "How to integrate APIs seamlessly."